A price-comparison service has its browser automation working: Claude asked to open a page and read it, and both actions ran. The developer's draft code merges the two outcomes into one chat message, and he isn't sure that Claude can tell which outcome belongs to which call.

The browser use tool on Claude Platform expects a specific reply. In the next Messages API request, the application sends a `user` message with one `tool_result` for each `tool_use` block. Each result carries the matching `tool_use_id` and echoes `"toolset_name": "browser"`. One such result, answering a `read_page` call, looks like this:

```json
{
  "type": "tool_result",
  "tool_use_id": "toolu_01UvHU5cDyTZ2vXKf5wCkPqR",
  "toolset_name": "browser",
  "content": [
    { "type": "text", "text": "link \"Pricing\" [ref_5]" }
  ]
}
```

Two calls need two of these blocks in the message's `content`. Every call must be answered, or the API rejects the next request.